**Q: What should my upload tool send back if the Claude app calling it can't send files? Python server.**

Raise `MCPError` with code `-32021`. Do this when three things hold together: the call doesn't declare upload support, the file's `size` is above 0, and the file has no `data`. With `mcp` 2.3.0:

```python
from mcp.shared.exceptions import MCPError

FILES = "io.modelcontextprotocol/files"

def check_upload(params, declared):
    file = params.arguments.get("file", {})
    can_upload = isinstance(declared.get("upload"), dict)
    if not can_upload and file["size"] > 0 and "data" not in file:
        raise MCPError(
            -32021,
            "This app can't send files to this connector, so the tool didn't run.",
            {"requiredCapabilities": {"extensions": {FILES: {"upload": {}}}}},
        )
```

`declared` is the set of file transfer settings that the call declares. The third argument is the error's data, which names the missing capability: `upload` in the experimental `io.modelcontextprotocol/files` extension.